Hana coaches a youth swim team and writes her practice schedules with Claude on her iPhone. This morning she picked the paid plan she wanted, got interrupted by a parent at the pool gate, and put the phone away. Later she wonders whether choosing the plan was enough.

It was the second-to-last step. Signing up for Claude Pro on the Claude app for iOS ends with following the payment instructions, which come after tapping "Get Pro plan" and complete the in-app purchase. To finish, Hana can take the route again. She opens the side menu, taps the gear (or her initials or photo) at the bottom left, taps "Upgrade" on the "Get more Claude" card in Settings, and taps "Get Pro plan." This time she follows the payment instructions through to the end.